The people who run a university's campus-dining chatbot sit in different departments: two in Engineering, one in Student Services. Each holds `roles/claude.admin` on the Google Cloud project, and Google blocks all three from the Claude Console. The administrator doesn't want to open the app to the whole campus.

When allowing the Claude Console app of Claude Models on Google Cloud (Anthropic managed) in the Google Admin console, the **Scope** step decides who is covered. To reach the `roles/claude.admin` holders, the administrator clicks **Select org units**, clicks **Include organizations**, ticks the checkbox for each organizational unit they're in (here both departments), clicks **Select**, and then **Continue**. Leaving the top organizational unit selected would cover everyone instead.

Those holders are the relevant group because `roles/claude.admin` is the only predefined IAM role that opens the Claude Console.